**I assumed tool calls get nested inside the assistant message in `traces/<id>.json`. Is that what hillclimb's built-in adapter reads?**

The format is flat. The built-in hillclimb adapter, which reads a run directory and produces the state behind `report.html`, takes `traces/<id>.json` directly as a `Turn[]` list, an ordered array of transcript entries. Every tool call is a separate `{role: "tool_call", name, content}` entry, and every tool result is a separate `{role: "tool_result", content}` entry, listed alongside the user and assistant turns:

```json
[
  { "role": "user", "content": "Is order 88 shipped?" },
  { "role": "tool_call", "name": "lookup_order", "content": "{\n  \"id\": 88\n}" },
  { "role": "tool_result", "content": "{\n  \"shipped\": true\n}" },
  { "role": "assistant", "content": "Yes, it has shipped." }
]
```